**What the stream reports once you stop an agent mid-task**

After you interrupt a running Claude Managed Agents (beta) session, the session goes idle and emits `session.status_idle`. The interrupt gets no stop reason of its own. It is reported with the same value that marks an ordinary finished turn, so code written for normal completion also fires after an interrupt. From there you can redirect the agent by sending a `user.message`. The shared value of `stop_reason.type` is `end_turn`.